# Four mistaken assumptions about running Claude Opus 5.6

**"The retention rule only concerns the Claude API."** Claude Opus 5.6 requires 30-day data retention, except for organizations eligible to use it with zero data retention (ZDR), and the requirement extends to cloud platforms. There, retention might need to be turned on. Amazon Bedrock adds two points to check before a switch: retention the account already enabled for another model can cover Claude Opus 5.6 too, and the question of who can use the model in AWS GovCloud (US) needs its own look.

**"Every migration failure is a 400 error."** Claude Models on Google Cloud (Google managed) answers Claude Opus 5.6 requests with a 403 error until data sharing is turned on. The exception is a project approved to use the model with ZDR, which is exempt.

**"Enabling 30-day retention affects only the Claude Opus 5.6 calls."** Legacy ZDR means any ZDR arrangement other than Enterprise Frontier Safeguards ZDR. When such an arrangement doesn't cover Claude Opus 5.6, the organization can enable 30-day retention for a workspace and call the model from it. That setting covers the entire workspace. A workload that needs Legacy ZDR therefore belongs in another workspace, on a model that doesn't require retention.

**"Once access works, conversation history can be edited freely."** Access and request rules are separate. A Messages API request to Claude Opus 5.6 that sends thinking blocks back must leave the earlier turns as they were, and altering them can return a 400 error.